**Q: What should I look at in our logs before trying hedged requests on the Claude API?**

Find out why the slow tasks are slow. A hedge starts a second attempt at a deadline and keeps whichever finishes first, so it is expected to help mainly where slowness comes from stalls or sampling variance. If a task is slow because it is long, its second attempt is long as well.

Then count how many recorded tasks would have reached your planned deadline. Each of those pays for a second attempt, and the charge is smaller if the slower attempt is cancelled. The extra cost grows with that share, so an early deadline that many tasks reach costs more than a late one. Hedge only operations that are safe to run twice.